# Worked example: tracing one request through the Anthropic SDK for Rust

A developer wants a command-line program that greets Claude and prints the answer. With the Anthropic SDK for Rust, a public beta that is added to a project by running `cargo add anthropic`, the whole program looks like this:

```rust
use anthropic::{
    Client,
    types::messages::{MessageCreateParams, MessageParam, Model},
};

#[tokio::main]
async fn main() -> anthropic::Result<()> {
    let client = Client::from_env()?;
    let params = MessageCreateParams::new(
        Model::ClaudeOpus5_6,
        [MessageParam::user("Hello, Claude")],
        1024,
    );
    let message = client.messages().create(params).await?;
    println!("{}", message.text());
    Ok(())
}
```

The `use` statement draws on two places. `Client` sits at the top level of the `anthropic` crate, while `types::messages` holds `MessageCreateParams`, `MessageParam` and `Model`.

Next comes the function signature. `#[tokio::main]` runs the async `main` on a tokio runtime, and the return type `anthropic::Result<()>` allows the two fallible steps to end in `?`. The final `Ok(())` reports success.

The value `params` describes the request before anything is sent. `MessageCreateParams::new` builds it from three arguments: the model as a `Model` value, `Model::ClaudeOpus5_6`; an array with a single user message made by `MessageParam::user("Hello, Claude")`; and the number `1024`.

Only the following line sends the request to the Claude API. `client.messages().create(params)` is awaited, and on success it returns a message. The program then calls `message.text()` to get the response text and passes it to `println!`.

To ask something else, the developer changes the string given to `MessageParam::user` and leaves the remaining lines as they are.